Live text commentary for a chess tournament runs six hours at a stretch, with Claude describing each move. The operator has heard that keyless credentials are short-lived and fears the feed will die mid-game unless every call site gets retry-and-renew logic.

Workload Identity Federation, which trades a JWT from your identity provider for a temporary Anthropic access token, leaves that work to the Anthropic SDK. The application builds its client without an API key and calls the Claude API just as before. The SDK attaches the federated access token to each request and repeats the token exchange ahead of expiry.

In Python, with the federation environment variables set:

```python
from anthropic import Anthropic

client = Anthropic()

message = client.messages.create(
    model="claude-opus-5-6",
    max_tokens=1024,
    messages=[{"role": "user", "content": "Describe the move 12. Nf5."}],
)
```

Confirm `ANTHROPIC_API_KEY` is unset, because a leftover key silently overrides federation.